# Reference card: how long a `wait` call is held

Claude's wait tool (`"type": "wait_20261101"`) belongs to async tools on the Messages API, which work on models that support them. To *hold* a wait call is to keep it unanswered until a background call completes or a time limit runs out. A loop holds only when the response contains nothing but `wait` calls and some call is still running. The answer travels in one message with any late results, meaning the final results of background calls.

Anthropic's Python tutorial loop computes the limit like this:

```python
limit = 0
if all(call.name == "wait" for call in calls):
    limit = MAX_WAIT_SECONDS
    for call in calls:
        timeout = call.input.get("timeout_seconds")
        if isinstance(timeout, int):
            limit = min(limit, timeout)
```

With `MAX_WAIT_SECONDS = 600`, which the tool declaration also passes as `max_wait_seconds`:

| `timeout_seconds` sent by Claude | Limit in seconds |
| --- | --- |
| Absent | 600 |
| `45` | 45 |
| `900` | 600, because the input can only lower the limit |
| `"45"` (a string) | 600, because non-integers are ignored |
| `120` and `20` on two wait calls | 20, the smallest |

A different constant, `MAX_IDLE_SECONDS = 1800`, applies when Claude ends its turn while a call is running. It plays no part in holds.

Once the hold is over, the loop chooses a single text and sends it to each wait call of that response. The first match wins:

1. Late results came in: `A result arrived.`
2. A call is still running: `No news. The wait ended after N seconds.`, where N is the time actually held, in whole seconds.
3. Nothing is running: `No call is running.`